Tomás, a freelance developer, has inherited a client's Zoom integration that fails with permission errors. He has the Zoom plugin for Claude installed and sees many skills in it, but he does not know which to open first.

The plugin's Token and Scope Troubleshooting guide, in Anthropic's knowledge-work-plugins repository, sets an order of three skills. First comes **zoom-oauth**, to understand which grant type (the way the app obtains its token) is in use and why. Second comes **zoom-rest-api**, to tie the failing endpoint to its required scopes and app type. Third, and optional, is **zoom-webhooks**, to verify that webhook requests are being validated correctly.

Tomás starts with the grant, moves to the endpoint that fails, and opens the webhooks skill only if he needs to check how the client's app validates incoming webhook requests.